Anders, a systems administrator, once ran an internal search tool that crawled company drives and built its own index. Before rolling out company-wide search in Claude, he wants to know whether it works the same way, with Slack and document content indexed elsewhere to answer questions.

Claude enterprise search, the "Ask Your Org" project on Team and Enterprise plans, does no external indexing. Search results are generated by making MCP calls, MCP being the open standard used here to reach connected tools. No data from connected services is indexed in Anthropic's systems for serving queries. What Anders's colleagues need is working connections: an Owner controls which apps are connected to the project, and each user authenticates with those apps using their own credentials.